**Q: Our customers send all sorts: drawings, STEP files, sometimes just a paragraph of specs. How does rfq-to-quote in Claude for Manufacturing handle each one when it models the part?**

The skill's design step, step 7, follows one of four geometry paths per line:

- **C2** builds the model from the drawing.
- **B** opens a different prior part's model, applies the drawing's changes and saves the result as a new document. The prior model is never overwritten, and the path falls back to C2 when that model is unavailable.
- **A** works from text specs, marks every dimension `from_text`, and yields a ROM (rough order of magnitude) only, never a firm quote.
- **C1** imports the STEP file and reads it. Nothing is generated, and the import is treated as unverified.